**The leak came from a server that also held our tunnel's private key. Do the archive steps cover that?** *Chatty version: it's a research preview MCP tunnel in claude.ai, the banner reads "This is a beta tunnel," and we've done all four steps.*

They don't. Those steps cut off the tunnel's access, and you complete the response by following the first of these cases that applies:

- **A private key, cluster, or host could be exposed:** follow the compromised MCP tunnel response. Each of the three counts as one of its cases, and it also covers an Owner's account that could be exposed.
- **An Owner's account could be exposed:** secure the account and check each tunnel.

Your situation matches the first case, through both the key and the host. The second is for when only an Owner's account is at risk.